An office manager at a small architecture firm spends part of each week on PDFs and other paperwork. Some documents need a signature, some need passages blacked out, and some need to be changed into another form. She already works in Claude Desktop and wants to handle these jobs from there instead of switching between programs.

Nutrient DWS, a plugin listed on the Claude marketplace, covers this kind of work. Its listing describes it in one line: "Process, sign, redact, and transform documents from Claude Desktop using Nutrient." The four verbs match her list of chores, and the place where they happen is Claude Desktop, with Nutrient doing the document processing. To get it, she opens the Nutrient DWS page on the Claude marketplace and uses the "Add to Claude" link, which opens in a new tab.